It is the end of the month, and a billing coordinator at a commercial law firm has an invoice to send to a long-standing client. She worries about hours that were never billed, costs that were left off, and time descriptions that the client might question.

The Referent plugin for Claude, listed in the Claude marketplace, includes a skill for this stage called `billing-prep`. It assembles and reviews a pre-bill in Referent, meaning the draft bill that is examined before an invoice goes to a client. The work includes collecting unbilled time and disbursements, auditing narratives (the written descriptions of the time worked), and flagging write-off candidates.

The skill can reach these records because the plugin connects Claude to the firm's Referent workspace over MCP, including time tracking and billing. The coordinator uses `billing-prep` before invoicing, since the pre-bill is what it assembles and reviews.